Marisol runs a small catering business and opens Claude to reach the menu where she used to manage her add-ons. She looks for the word Customize in the sidebar and can't find it. Nothing is broken: on accounts that have the unified Plugins page, Customize now reads Plugins in the sidebar, the chat menu, and settings.

The rename goes with a larger consolidation. One Plugins page replaces the separate Skills, Connectors, and Plugins tabs, so Marisol finds, adds, and manages all three kinds from a single place by clicking "Plugins" in the sidebar. Free, Pro, Max, and Ultra plans have the page now. Team plans get it gradually from November 30, 2026, and Enterprise plans follow in the weeks after.